Two codebases power a travel itinerary service: a Ruby web app where customers chat with Claude about trips, and a Python worker that has Claude summarize hotel descriptions overnight. The lead developer wants both on the same, newer API version and needs to know which library release to pin in each.

For Claude API version `2026-10-21`, the number happens to match. The Python worker needs version 2.0.0 of the `anthropic` package, and the Ruby app needs version 2.0.0 of the `anthropic` gem. Each is the first release for its language to use `2026-10-21`. The upgrade is what changes the version, because an Anthropic SDK sends requests with the API version that was current when its major version came out.

In each codebase, the upgrade ships alongside the fixes for breaking changes and for the new SDK version, after testing against `2026-10-21`.